A waitlist controlled access, and the prices and rate limits matched those already set for Claude Opus 4.6. Those were the terms Anthropic announced on May 12, 2026, when it brought Claude Opus 4.7 into fast mode, its research preview for much faster output at premium pricing on the API.